**An error about a flag that was never typed**

A Windows administrator opens PowerShell ISE, types `claude`, and expects the Claude Code interface. She gets this:

```text
Error: Input must be provided either through stdin or as a prompt argument when using --print
```

She never passed `--print`, so the wording looks wrong. Bare `claude` needs stdout to be a terminal in order to start the interactive UI. When stdout is redirected, or the console isn't a real terminal, as with PowerShell ISE and some IDE output panes, `claude` runs non-interactively instead. That is the same mode as `claude -p`, and it requires a prompt. She supplied none, so the error names `--print` even without the flag.

To get the interactive UI she should run `claude` in a real terminal, such as Windows Terminal or the PowerShell console.